SCIM provisioning makes the identity provider (IdP) the source of truth for Claude Enterprise user accounts once it is enabled. Before the migration from Standard and Premium seats to usage-based Claude Enterprise seats, an organization using SCIM should confirm that all of its Claude Enterprise users are listed in the IdP. Claude accounts are associated with user emails, so a user whose email has changed in the IdP could lose access to Claude.